Tasklet, a startup whose users describe tasks for cloud agents built on Claude, grew revenue 160% month over month, according to Anthropic's customer case study on the company. The same case study reports that Tasklet passed $2.5M in ARR (annual recurring revenue) within five months of launch. Tasklet had launched publicly by October 2025.